Comparing a member's Office Agent use in Excel, Outlook, PowerPoint and Word is possible with the Claude API's List User Activity endpoint (`GET /v1/organizations/analytics/users`, beta), open to Claude Enterprise organizations with the `read:analytics` scope. Every one of the four products gets an identical set of counts in the example response: `message_count`, `distinct_session_count`, `connectors_used_count`, `distinct_connectors_used_count`, `skills_used_count` and `distinct_skills_used_count`. They are stored under the keys `excel`, `outlook`, `powerpoint` and `word`, all nested in `office_metrics`.